**Q: Any official courses for learning Claude Code? I don't have a training budget and can only study in odd evenings.**

Claude Academy fits both constraints, because its courses are free and self-paced. You'll find it at academy.claude.com. Two of the courses it offers are about Claude Code, Anthropic's agentic coding tool:

- "Claude Code 101": https://academy.claude.com/courses/claude-code-101
- "Claude Code in Action": https://academy.claude.com/courses/claude-code-in-action

Once Claude Code is installed, you can also work through the Claude Code Quickstart, which walks you through a first real task, from exploring a codebase to committing a fix.